An operations engineer at a small consultancy moved a Zoom App from a developer's laptop to the company's server on Friday. It ran perfectly before the move and now doesn't work.

The Zoom plugin in Anthropic's knowledge-work-plugins repository includes a quick diagnostic workflow for Zoom Apps SDK problems, with a branch labeled "Works locally, fails after deploy?" It asks three questions.

First, was the domain allowlist updated? The allowlist is in the Zoom Marketplace under Feature > Add Allow List, and a domain missing from it produces a blank panel.

Second, is HTTPS configured?

Third, do cookies use SameSite=None and Secure=true? The same guide says that cookies fail to persist with the wrong settings, and it gives them in code as `sameSite: 'none', secure: true`.